Claude prompt caching's 1-hour duration loses to the 5-minute default in two situations. The first is a loop with no pauses: in Anthropic's measurements the default cost about 19% less on Claude Sonnet 5.5 and about 15% to 18% less on Claude Opus 5.5. The second is a gap longer than an hour, on any model. Both durations have expired by then, and the 1-hour setting re-writes the prefix at its higher write price of 2x the input price, against 1.25x for the default.